**`process_tool_call` in the calculator recipe**

`process_tool_call` is the developer-written Python function that executes tool requests in the Claude Cookbook calculator tool recipe (April 3, 2024). Claude only asks for the call, and this code runs it:

```python
def process_tool_call(tool_name, tool_input):
    if tool_name == "calculator":
        return calculate(tool_input["expression"])
```

For `15910385 / 193053` it returned the string `82.41459599177428`. The `calculate` function it invokes relies on Python's `eval()`, which the recipe labels bad practice and uses for demonstration only. In production the recipe recommends a safer alternative such as `ast.literal_eval` or a math parser.